# Incident review: admin scripts stopped after a sign-in change

**Scenario.** A team that operates a self-hosted Claude Managed Agents server edited its YAML settings file and restarted the server. That night, scheduled scripts that call the admin CLI with the server API key all failed.

```yaml
auth:
  refuse_server_api_key: true
  issuers:
    - name: workforce
      issuer_url: https://sso.example.com
      audiences: [cma]
      roles:
        - group: infra
          role: admin
      login_client_id: cma-terminal
```

**Cause.** The server behaved as configured. `auth.refuse_server_api_key` is `false` by default. With `true`, the server refuses the server API key on every route, and every admin CLI command that takes the key fails. The value `true` also needs at least one issuer, and this file has one.

**A fix that could not work.** The on-call engineer looked for an environment variable to switch the setting off. None exists. Both `auth.refuse_server_api_key` and `auth.issuers`, the list of OpenID Connect issuers whose tokens the server accepts, are file-only settings. Reverting meant editing the file and restarting again.

**Second finding.** The outbound firewall admitted `sso.example.com` only. The server fetches signing keys from the `issuer_url` host and from the `jwks_uri` host that the issuer's discovery document names, and this provider used a different host for the second. The team admitted that host too. The alternative was `jwks_file`, a path to a JSON Web Key Set file that the server reads without ever contacting the issuer. The reviewers also confirmed that `issuer_url` equals the tokens' `iss` claim exactly.

**Terminal login.** `login_client_id` names the application that terminal login uses, and no other issuer may set it. The entry omits `login_scopes`, so the login requests the default `[openid]`. That field can be added here because `login_client_id`, which it needs, is present.